**The stored reply is a Message object**

Noor is building an internal viewer for flagged conversations. Her app already renders Claude API replies, and she was about to write a second renderer for the stored ones.

The shape is one she knows. In a response from Get Review Item, the beta Compliance API endpoint that returns a message Anthropic flagged for review, `details.content.response` is a Message object with `"type": "message"` and `"role": "assistant"`. Its fields include `id`, `container`, `content`, `context_management`, `model`, `stop_reason`, `stop_sequence`, `usage`, `incomplete_content` and `input_transformations`. A shortened sample:

```json
{
  "id": "msg_013Zva2CMHLNnXjNJJKqJ2EF",
  "model": "claude-opus-5-5",
  "role": "assistant",
  "stop_reason": "end_turn",
  "stop_sequence": null,
  "type": "message"
}
```

The stored Message omits thinking blocks and unpublished fields. Noor's viewer must also handle a null `response`, which happens when none was stored, for example because the client disconnected.